**Finding out what was said and shared in Claude**

Knowing who logged in and when does not reveal what a member said to Claude or which files were shared. Answering those questions takes a record that contains chat data and file content as well as activity feed events, and for Claude that record is the Compliance API. Having it turned on does not by itself settle any legal question: an organization's legal and compliance owners make the call on whether it satisfies a particular legal or regulatory requirement.